# Troubleshooting: an `Mcp-Param-` header begins with `=?base64?`

**Applies to:** Model Context Protocol (MCP) traffic on the Streamable HTTP transport using the headers designed in SEP-2243 (created 2026-02-04, Final). Check the current MCP specification for changes made after finalization.

**Symptom.** Proxy logs show most mirrored tool arguments as readable text, but one looks scrambled:

```http
Mcp-Param-Tenant: acme
Mcp-Param-Tenant: =?base64?IGFjbWU=?=
```

The two lines come from two different requests.

**Cause.** An `Mcp-Param-{Name}` header mirrors a tool argument. The second request's argument was `" acme"`, with a leading space. A value that has leading or trailing whitespace, non-ASCII characters or control characters is unsafe as plain ASCII header text, so it is Base64-encoded and wrapped as `=?base64?{value}?=` under the same header name. This is called sentinel wrapping.

**Fix.** Have the component that reads the header test for the prefix and decode only when it is present.

**Do not send the raw value instead.** Clients MUST follow the proposal's Value Encoding rules, which keep control characters out of header values and encode non-ASCII text in Base64. The rules defend against header injection, in which characters such as `\r\n` let an attacker add headers or cut the header section short.

**Do not encode everything for consistency.** SEP-2243 considered unconditional Base64 and rejected it. Its rules would have been the simplest, but `acme` would have become unreadable too, and every intermediary would have needed to decode before inspecting any value, working against the proposal's purpose.

**Do not treat the wrapped value as hidden.** Anyone reading the log can decode `IGFjbWU=`. Base64 encrypts nothing and offers no confidentiality.